`sources` is an attribute of `anthropic_beta_claude_tag_slack_channel`, the resource in the Anthropic Terraform provider (public beta) for a Slack channel set up for Claude Tag. It is broken into one nested schema per setting, among them `instructions`, `model`, `reply_mode` and `guest_policy`. Every attribute listed inside these nested schemas is read-only.

```text
sources.instructions
sources.model
sources.reply_mode
sources.guest_policy
```